**The `thinking` field of `thinking_delta`**

`thinking_delta` is a delta variant in streamed responses from the beta Claude Messages API, and its `thinking` string holds the incremental thinking text for one content block. A client concatenates the `thinking` values of successive `thinking_delta` events to assemble that block's full `thinking` value. The two example deltas below combine into "First, read the question."

```json
{"type": "thinking_delta", "thinking": "First, read ", "estimated_tokens": null}
{"type": "thinking_delta", "thinking": "the question.", "estimated_tokens": null}
```